Admins of a tabletop role-playing companion app pick a model for each campaign from a dropdown, and the chosen string is saved in a database column. Years of rows hold Amazon Bedrock names in two styles, and the team is moving to Claude Platform on AWS, which Anthropic operates.

Those saved strings need a data migration, because model IDs differ between the platforms. For Claude Haiku 4.5, two Bedrock spellings map to one target:

| Where it was used | Old ID | New ID |
| --- | --- | --- |
| `bedrock-mantle` | `anthropic.claude-haiku-4-5` | `claude-haiku-4-5` |
| `bedrock-runtime` | `anthropic.claude-haiku-4-5-20251001-v1:0`, with a `us.` or `global.` inference profile prefix | `claude-haiku-4-5` |

In this example the new ID has no `anthropic.` prefix, no inference profile prefix, and no date or version suffix. The team updates both the dropdown options and the existing rows.